**Fixing an `invalid_scope` error for `offline_access` in Claude Desktop**

An authorization server may refuse the `offline_access` scope and return `invalid_scope` during Claude Desktop single sign-on to an LLM gateway. The scope can be on the request even when you didn't list it: with `bearerTokenType: "access_token"`, the app adds it to your `scopes` value automatically. The fix has two parts. Put your provider's own refresh-token scope into `scopes`, and set `appendOfflineAccess` to `false` so the app stops adding `offline_access`. Organizations on Entra ID, Okta, or Auth0 should keep the automatic behavior.